**I'm new to this plugin. If a Claude for Manufacturing skill figures something out by itself instead of copying it from a system, does the next skill in the chain learn how it got there?**

Yes. The plugin's handoff contracts, the files that fix the shape one skill emits and another consumes, require every derived field to carry its provenance. A derived field is anything that the producing skill worked out rather than read. Its provenance records where it came from: which file, which page, which record or which prior job. So if a skill arrived at a value by looking at an earlier job, the payload names that earlier job alongside the value, and the receiving skill gets both.